# How to delete a file through the Compliance API with curl

These steps remove one chat file using the Delete file endpoint of the Claude API's Compliance API. The removal is permanent and irreversible, so finish step 1 carefully before running step 3.

**1. Put the file's ID in a shell variable.** The endpoint identifies its target by the path parameter `claude_file_id`, a string containing the file's tagged ID, such as `claude_file_abc123`. Confirm that it is the file you intend to destroy.

```bash
CLAUDE_FILE_ID=claude_file_abc123
```

**2. Make your key available.** The command below reads the key from the environment variable `ANTHROPIC_COMPLIANCE_API_KEY` and sends it as a bearer token in the `Authorization` header. It does not send `x-api-key`, which is an optional header on this endpoint.

**3. Send the request.**

```bash
curl https://api.anthropic.com/v1/compliance/apps/chats/files/$CLAUDE_FILE_ID \
    -X DELETE \
    -H 'anthropic-version: 2026-10-21' \
    -H "Authorization: Bearer $ANTHROPIC_COMPLIANCE_API_KEY"
```

The `-X DELETE` flag sets the HTTP method, and the variable from step 1 fills in the last segment of the URL. The version header carries the value `2026-10-21`. Note the double quotes around the `Authorization` header, which let the shell expand the key variable.

**4. Read the confirmation.** The JSON response can include a field called `type`, a constant string that confirms the deletion. Its value, which is also its default, is `"claude_file_deleted"`. The field is optional in the response.